For an online course platform's help widget, Diego is building three buttons. One lets a student take a break from sharing the screen with an agent, one picks the sharing back up, and one stops it for good. He needs to know what each click handler should call.

The widget uses the Zoom Cobrowse SDK, and `cobrowse` is his `ZoomCobrowse` instance. The features reference in the partner-built Zoom plugin, found in Anthropic's knowledge-work-plugins repository, groups the relevant methods under session control. Pausing and resuming are a pair of calls:

```javascript
cobrowse.pause();
cobrowse.resume();
```

Ending the session has its own method:

```javascript
cobrowse.endSession();
```

Diego wires the break button to `pause()`, the continue button to `resume()` and the stop button to `endSession()`. The reference shows all three called without arguments.